**Are User Profiles still beta in the Anthropic Go SDK?**

*I thought User Profiles were beta-only, so I've avoided them in Go. Still true? And are there webhooks for them?*

No longer true: version 1.83.0 of the Anthropic Go SDK made User Profiles generally available on 2026-10-20. That same day, 1.84.0 added organization webhook endpoints and user profile enforcement events. Version 2.1.0 (2026-10-21) gave user profiles enforcement status, enforcement actions and a filter, and 2.4.0 (2026-10-26) added `user_profile_id` to External Keys and Workspaces.

On webhooks specifically, 2.8.0 (2026-11-09) introduced the `user_profile.program_status_updated` event, and organization webhook endpoints accept it from that release.